The menu-translation tool for a food-truck festival already has one Azure-hosted Claude deployment, and its developer wants test deployments at each model tier with the same hosting. The portal catalog lists each model once, however many hosting options it has, so the candidates are not obvious.

Claude in Microsoft Foundry offers eight models hosted on Azure, meaning an Anthropic-operated service running on Azure infrastructure:

| Family | Default deployment names |
| --- | --- |
| Opus | `claude-opus-5-5`, `claude-opus-5`, `claude-opus-4-8` |
| Sonnet | `claude-sonnet-5-6`, `claude-sonnet-5-5`, `claude-sonnet-5` |
| Haiku | `claude-haiku-5-5`, `claude-haiku-4-5` |

Each of the eight can also be hosted on Anthropic. To select hosting explicitly in the new Foundry portal, choose **Deploy**, then **Custom settings**, and pick the labeled version under **Model version**. Choosing **Default settings** gives these models Azure hosting automatically.